Offering classification is the setting that most requirements hinge on when you offer Enterprise Frontier Safeguards (EFS) to your own customers, who are called end customers. Each offering is classified as either promptable or non-promptable. That classification decides two things for the offering: which of its end customers you can serve with EFS, and how many user profiles you need in order to cover them. Because it applies per offering, a business with several offerings considers each one separately.